**Counting the remaining fields: a rule for building Managed Agents objects in C# and Go**

After the move to Claude API version `2026-10-21`, a required `Type` with one legal value is a constant that the SDK supplies. The C#, Go, Java, PHP, and Ruby SDKs all made this change, removing the single-member enums while leaving the JSON as it was. For the beta Managed Agents types in C# SDK v13 and Go SDK v2, the way to build an object follows from what remains once `Type` is gone.

**Something remains: set it and omit `Type`.** A text block still needs its text.

```csharp
new BetaManagedAgentsTextBlock { Text = "Hello Claude!" };
```

```go
anthropic.BetaManagedAgentsTextBlockParam{
	Text: "Hello Claude!",
}
```

The C# version no longer has `Type = BetaManagedAgentsTextBlockType.Text`, and the Go version no longer has `Type: anthropic.BetaManagedAgentsTextBlockTypeText`. Go marshals the absent field as its one value.

**Exactly one required property remains, in C#: pass it to the constructor.** The text block qualifies, so this shorter form is valid as well:

```csharp
new BetaManagedAgentsTextBlock("Hello Claude!");
```

**Nothing remains: build it empty.** The always-allow policy is the example. C# uses a constructor with no arguments for a class that has no required property left:

```csharp
new BetaManagedAgentsAlwaysAllowPolicy();
```

Go offers two routes for a struct whose only field was `Type`. One is the new constructor `NewBetaManagedAgentsAlwaysAllowPolicyParam()`. The other applies when the struct is a member of a union, where the union's field can point to the empty struct: `OfAlwaysAllow: &anthropic.BetaManagedAgentsAlwaysAllowPolicyParam{}`.